**A smaller context from the same request**

A developer comparing requests before and after adopting tool search on Claude 4.5 or a later model will see that no tool definition has left the payload. That is expected. Searching the catalog and turning `tool_reference` pointers into complete definitions both happen server-side, and the Claude API needs the full text of every tool on each request to do them. What shrinks is the set of definitions placed in Claude's context window, and that is the thing `defer_loading: true` controls.